**Meaning of `access_denied` compared with `server_error`**

`access_denied`, sent in the `error` query parameter to your app's redirect URI, covers two cases in Claude Platform OAuth (beta): the person turned the request down, or the person isn't able to approve it. `server_error` arrives the same way and has a different cause. It reports that `auth.claude.com` itself failed while processing the request, and the right response is to ask the person to try again.